**Troubleshooting: A Java Message That References a Files API File Starts Failing**

**Symptom.** A Java service uploads a PDF to the Claude Files API, saves the file ID, and references that file in Claude API messages. The messages worked at first and now fail. The service uses the Anthropic Java SDK (2.56.0 or later) with `client.files()` and no beta header, and builds its reference like this, where `meta` is the `FileMetadata` from the upload:

```java
import com.anthropic.models.messages.DocumentBlockParam;

DocumentBlockParam doc = DocumentBlockParam.builder()
    .fileSource(meta.id())
    .build();
```

**A cause to check.** The file may have expired. Any message pointing at an expired file fails, and a file has an expiry when its upload set `expiresInSeconds`.

**Diagnosis.** Look at the upload code for a call to `expiresInSeconds`, then examine the file's metadata. The method `.retrieveMetadata(String fileId)` on `client.files()` takes the saved ID. On a `FileMetadata` object, `expiresAt()` returns an `Optional`. An empty result means that the file was stored without an expiry, so expiry does not explain the failure.

**Fix.** An existing file's expiry cannot be altered once the upload is done. Upload the PDF again, choose a lifetime long enough for the work, and build the document block from the new upload's `id()`.

**Related tools.** Alongside `upload` and `retrieveMetadata`, `client.files()` provides `.list()`, `.delete(String fileId)` and `.download(String fileId)`. The last two take a file ID as their argument.